`managed-settings.json` holds the allow and deny rules that determine which tools Claude Code can use. On Claude Enterprise, admins set these rules in a native UI. Claude Console/API has no native UI for enforcing Claude Code policies. Organizations on Console have to push the settings to developer machines themselves, using mobile device management (MDM) tools such as Jamf or Intune, or configuration management tools such as Ansible or Puppet.